**Tips for using `/vendor-review`**

Among its tips, the `/vendor-review` skill in Anthropic's Operations plugin (anthropics/knowledge-work-plugins) recommends uploading the vendor's proposal, because pricing, terms and SLAs (service level agreements) can be extracted from vendor documents. For renewals, it advises including current spend. The stated reason is that knowing what is paid now helps evaluate price changes.